**Q: I configured a proxy for Claude Desktop on 3P, so every connection from the machine's Claude setup shows up in the proxy logs now, right?**

No. The `egressProxyUrl` key routes the app's and the agent's traffic through an HTTP proxy, but several kinds of traffic are not proxied:

- the workspace VM on Linux
- EDR sensors
- credential and header helper scripts
- update downloads
- the OS identity broker
- the system browser

Switching to a proxy auto-config file does not close those gaps. Anything that skips `egressProxyUrl` also skips the PAC file that you set with `egressProxyPacUrl`, so a helper script or an update download bypasses both settings alike.